At a weekend hackathon, Priya wants visitors to pick a recording in their browser, upload it and get text back. The documentation examples she has found all send JSON, and she is unsure whether a plain file upload can work.

The Scribe skill of the Zoom plugin for Claude (anthropics/knowledge-work-plugins) covers this in its "Samples Validation" reference. Drawing on Zoom's official scribe-quickstart, it notes that Zoom Scribe fast mode can be proxied as multipart upload handling on your own server, even though the docs show JSON examples. Multipart is the request format that carries an uploaded file.

So Priya's server can accept the multipart upload and act as the proxy to fast mode. For holding the upload, the reference says `multer` memory storage is enough for a small fast-mode demo. That statement is limited to a small demo, which is what she is building.